**Q: Our Zoom meeting page sits behind Cloudflare Workers. What would a Worker that adds the SharedArrayBuffer headers look like?**

The Web SDK Embedding guide in the Zoom plugin for Claude, a partner-built plugin in Anthropic's knowledge-work-plugins repository, shows this Worker:

```javascript
addEventListener('fetch', event => {
  event.respondWith(handleRequest(event.request));
});

async function handleRequest(request) {
  const response = await fetch(request);
  const newResponse = new Response(response.body, response);
  newResponse.headers.set('Cross-Origin-Opener-Policy', 'same-origin');
  newResponse.headers.set('Cross-Origin-Embedder-Policy', 'require-corp');
  return newResponse;
}
```

It listens for the `fetch` event and fetches the original request. The result is copied with `new Response(response.body, response)`, and `headers.set` is called on the copy to give `Cross-Origin-Opener-Policy` the value `same-origin` and `Cross-Origin-Embedder-Policy` the value `require-corp`. The Worker then returns that new response.